Forty riders need their pickup addresses converted to coordinates, and a carpool app's agent requests each conversion from the app's own code. Since the mapping vendor accepts bulk requests, the developer buffers incoming calls and replies once ten have piled up. The buffer sometimes sticks at seven, and nothing more arrives.

The buffer itself is the likely cause. In a Claude Managed Agents session created with async tools, the server can hold back a tool call until the client has answered others. A client that waits for more calls may be waiting for ones that its own silence is delaying.

The fix is to drop the threshold. Each `agent.custom_tool_use` event with `evaluated_permission` set to `allow` gets started on arrival, and its `user.custom_tool_result` goes out through `events.send` when ready. Replies are accepted in any order and while the session is still `running`.